After a design contest ends, entrants on a logo-brainstorming site can still post to their old agent conversations. The developer hid the text box, but would rather freeze each conversation on the server and keep what was said.

Archiving does this in Claude Managed Agents (beta). An archived session no longer accepts new events, and its history is preserved. In Python:

```python
client.beta.sessions.archive(session.id)
```

A session whose status is `running`, meaning the agent is actively executing, can't be archived. Send a `user.interrupt` event by itself, wait for the status to become `idle`, and then archive. If a workflow run is still open, archiving might return a 400 error even on an `idle` session, or it might succeed and end the run, so have runs stopped or finished first. An archived session's status is `terminated`. Deleting is the wrong tool here, because it permanently removes the record and events.